**Putting an outside file into a Cowork artifact**

A real copy is what works when a particular local file must go into an artifact and it sits outside the folders connected to a Cowork session running locally in the Claude Desktop app. Place the copy in a connected folder, make sure it's a regular file since a symlink won't do, and repeat the request. When any suitable file will serve, you can generally skip this, because Claude Code's refusal about reading `from outside this session's connected folders, or through a link` already redirects Claude to a plain file inside them.